**Q: We're on Infor M3. Anything to watch for when root-cause-capa traces a material lot back to its receipt?**

One thing. The root-cause-capa skill in Claude for Manufacturing notes that Infor M3 receipts carry no lot, and it points to `../../shared/erp-connectors.md` for that detail. The skill reads work orders, lots and material receipts from the ERP, but on Infor M3 the receipt record does not say which lot it belongs to. So the skill asks for the lot-to-receipt link, and it treats that link as unverified until it is confirmed. Expect to be asked which receipt goes with the lot under investigation. The skill states this caveat for Infor M3, one of its two named ERPs alongside Oracle NetSuite.